A freelance regulatory affairs professional uses Claude.ai on his own and has just finished adapting a downloaded protocol-drafting ZIP file to the way he works. The file sits on his desktop, and he isn't sure how to get it into Claude.

That ZIP is `clinical-trial-protocol-skill`, the Clinical Trial Protocol Draft Generation demo skill, which generates an initial phase 2 or 3 protocol draft from early device or drug documentation. As an individual Claude user, he adds it in three moves:

1. Open skills in Claude and select Add.
2. Choose the upload option.
3. Select the skill zip file.

If skills or Add don't appear, he searches Settings for "Code execution" and makes sure it is on; someone on a Team or Enterprise plan contacts their team admin instead. Reviewing the README.md file comes before first use.